**Q: So at Anthropic, Claude just sends the sales emails on its own, right?**

No. Anthropic business development rep John Albert wrote on August 7, 2026 that on Anthropic's business development team Claude generates drafts, but the reps still read, edit and send them. He turns this practice into advice for other business development teams getting started with Claude: "Keep a person on every send." The team's hourly inbox skill follows the same pattern. It scans a rep's inbox, finds every thread the rep needs to answer, and drafts a reply that the rep reviews before sending.